A tester at a small consultancy drags the corner of the team's Windows meeting app and reports that the video tiles stay where they were. The developer, Aisha, needs to know when to rearrange them and in what order.

The Custom UI Video Rendering example for the Zoom Meeting SDK on Windows, in the Zoom plugin of Anthropic's knowledge-work-plugins repository, re-lays out its video elements in response to two things: `onLayoutNotification` and the `WM_SIZE` window message. Its `LayoutVideoElements()` function reads the window's client area, resizes the video container to fill the window, and only then positions the elements.

```cpp
RECT clientRect;
::GetClientRect(hMyWindow, &clientRect);
int totalWidth = clientRect.right - clientRect.left;
int totalHeight = clientRect.bottom - clientRect.top;

// Resize container to fill window
pVideoContainer->Resize(clientRect);
```

After `Resize`, the function calls `SetPos` on each element with a rectangle computed from `totalWidth` and `totalHeight`. Aisha can call the same function from both triggers.